**Worked example: scopes for a Zoom Team Chat migration tool**

Suppose a developer is planning a tool that migrates chat data into Zoom Team Chat and then tidies the resulting channels. The scope names come from the granular OAuth scope reference in the Zoom plugin for Claude, in Anthropic's knowledge-work-plugins repository. A granular scope is the permission string that an API endpoint lists.

The migration endpoints leave no choice of form, because each one requires a scope ending in `:admin`. The tool needs four write scopes, for a channel, its members, messages and reactions, and two read scopes, for the migrated Zoom channel IDs and user IDs:

```
team_chat:write:migrate_a_chat_channel:admin
team_chat:write:migrate_channel_members:admin
team_chat:write:migrate_chat_messages:admin
team_chat:write:migrate_chat_message_reactions:admin
team_chat:read:migrated_channels:admin
team_chat:read:migrated_users:admin
```

For the cleanup, the developer turns to the account-level channel endpoints. Searching a user's or the account's channels has a write-type scope, `team_chat:write:search_channels`, with `team_chat:write:search_channels:admin` as the alternative. A channel is fetched with `team_chat:read:user_channel`, changed with `team_chat:update:user_channel` and removed with `team_chat:delete:user_channel`. Several channels are removed in a batch with `team_chat:delete:channels`. Each of these four has an `:admin` variant.

Membership comes last. The tool checks who is in a channel with `team_chat:read:list_members` and invites people with `team_chat:write:members`, and both scopes have `:admin` variants. If it must also take people out, one at a time or in a batch from a user's channel, the only scope listed for either endpoint is `team_chat:delete:member:admin`.